**A plugin showed up in one of our Slack Bundles and nobody remembers when. Do these changes leave any trace?**

They do. Changing the plugins of a Claude Tag Bundle records a Claude Tag Activity Feed event, so the Activity Feed is where a plugin change is recorded. A Bundle gives Claude tools in the Slack channels and workspaces it's attached to and can load plugins into Claude's sessions.

That record is useful because an added plugin's hooks and MCP servers run in the sessions that use the Bundle. To see what the Bundle holds right now, read its `plugin_ids` through the Claude Tag API with an Enterprise Admin API key that has the `read:claude_tag` scope. The API is in beta and available only to Claude Enterprise organizations.